**Zoom chat call returns "invalid access token". What should I check?**

Check three things, according to the API reference in the team-chat skill of the Zoom plugin, a partner-built Claude plugin in Anthropic's knowledge-work-plugins repository. That file covers both the user-level Team Chat API and the bot-level Chatbot API, and its notes give one checklist for "invalid access token" errors.

One item is the app type, meaning whether your Zoom app is General App OAuth or another type. Another is the scopes, the permissions attached to the app's access. The last is whether the user re-consented after scope changes. If you edited the scopes at some point, find out whether the user granted consent again afterward.